A device outside the console's management is the place to try a Claude Platform on AWS connection for Claude Desktop on 3P: set up your method there (AWS sign-in, AWS profile or helper script) and run the test in the app. The whole fleet also needs version 19.9903.0 or later of Claude Desktop, and the firewall has to let devices reach the provider's hosts. With those done, an admin can go on to configure the provider in the Enterprise Admin Console.